**Scopes** is an optional field in the connect form for Claude Tag's Salesforce connector, and it is located on the form's **Advanced** tab. The field should stay empty in the ordinary case. The one exception is a Salesforce app (the connected app or External Client App that supplies the credential) that requires specific scopes, in which case those scopes are entered there.